The `search-discovery` skill in Anthropic's `anthropics/commerce-agents` repository requires a price check from the shopping agent. Before saying that several options fit under a figure, the agent adds up their prices. If the sum is over the figure, the agent gives the customer the sum and follows the instruction to "offer no chip for a bundle the sum rules out."